**Session events in the Zoom Video SDK for Web**

The session events of the Zoom Video SDK for Web are `connection-change`, `user-added`, `user-removed` and `user-updated`. As the Zoom plugin's API reference lists them, `connection-change` fires when the connection state changes and carries a `ConnectionChangePayload`. The three user events report a participant joining, leaving or being updated, and each passes an array rather than a single object.

```
connection-change  ConnectionChangePayload
user-added         ParticipantPropertiesPayload[]
user-removed       ParticipantPropertiesPayload[]
user-updated       ParticipantPropertiesPayload[]
```